The excel-visual skill, included in the Zebra BI plugin for Claude, works on the data selected in Excel and turns it into a Zebra BI chart or table in IBCS notation. The result shows actuals against previous year, plan or forecast. Variances, the differences between actuals and the figures they are compared with, are marked in green and red.